**If my screen is already small, will a scale-factor helper enlarge the screenshot?**

*Python, computer use, a model earlier than Claude Opus 4.7. Some machines are 1024x768, others 1512x982.*

Not if the factor is capped at 1.0. This helper targets the earlier-model limits of 1,568 px on the long edge and 1.15 MP total:

```python
import math

def get_scale_factor(width, height):
    return min(
        1.0,
        1568 / max(width, height),
        math.sqrt(1_150_000 / (width * height)),
    )
```

For 1024x768 it returns 1.0, so nothing changes. For 1512x982 the pixel total is the binding constraint, and the scale is about 0.88, giving a 1330x864 screenshot. Multiply the screen's width and height by the scale when capturing, and divide Claude's `x` and `y` by it before clicking. Claude Opus 4.7 and later have higher limits, so these constants don't describe them.